To call Claude Models on Google Cloud (Anthropic managed) from your own machine as yourself, your Google account needs `roles/claude.user` on the project. You can see gcloud's current project first:

```bash
gcloud config get-value project
```

If you're allowed to change that project's IAM policy, bind the role to your account with `add-iam-policy-binding`, substituting your project ID and email address for the placeholders:

```bash
gcloud projects add-iam-policy-binding my-project-id \
  --member="user:you@example.com" \
  --role="roles/claude.user"
```